`agent.query` is the root span in the audit trail that Claude for M365 (the add-in for Excel, PowerPoint, Word, and Outlook) sends to a custom OpenTelemetry collector. Its SpanKind is `INTERNAL`. The add-in creates one per user turn and sends it when the turn ends: when Claude finishes, the user presses Stop, an error ends the turn, or the user starts a new chat. If the task pane closes or reloads earlier, delivery is best effort. Custom collectors are available to Claude Enterprise organizations and direct-provider deployments.